Before a Friday release, Amara has four unrelated tickets: a broken export button, a typo-ridden settings page and a flaky date test in the web app, plus a logging fix in a separate API project. She has been feeding them to her coding assistant one at a time, afraid that simultaneous jobs would trample each other's files.

With Claude Code cloud sessions, which run on cloud infrastructure against her GitHub repositories, she can run the tasks in parallel. Each task gets its own isolated environment, proceeds independently and produces its own pull request when complete. They can cover different issues or different repositories, and more than one task can work on the same repository at the same time. Amara starts four tasks, three on the web app and one on the API, and reviews four separate pull requests.